The renewal-tracker skill, in the commercial-legal plugin of Anthropic's claude-for-legal repository, begins by reading its renewal register, the YAML file that holds one entry per contract. The file's path is:

```
~/.claude/plugins/config/claude-for-legal/commercial-legal/renewal-register.yaml
```

That location is the config directory, which the skill notes survives plugin updates, so the register's entries remain in place when the plugin is updated.